**Claude for Small Business: a timeline**

**May.** Anthropic launched Claude for Small Business, a set of connectors and ready-to-run workflows that put Claude inside the tools small business owners depend on. Anthropic names seven companies as its original, and continued, partners: Intuit QuickBooks, PayPal, HubSpot, Canva, Docusign, Google Workspace and Microsoft 365.

**Spring.** On the first leg of the Claude SMB Tour, more than 1,000 owners in 10 cities told Anthropic what Claude should take on next. About a third wanted help growing the business, which meant generating leads, answering inbound inquiries and writing proposals. Many also asked to have day-to-day reporting handled for them.

**The new release.** Anthropic says it built its next release around those requests. The release brought Claude for Small Business to 43 workflows and added 27 new integrations with tools that small businesses already use, among them Shopify, Salesforce, TikTok, Atlassian, Zoom, Xero, Gusto, Square, Stripe and Zapier. In Anthropic's description, the new workflows extend Claude from running the back office to growing the business. When this release was announced, Claude for Small Business had been installed more than 900,000 times.

**Fall.** Together with the release, Anthropic announced that the tour would return with free workshops in 10 US cities. It also said that more than 150 organizations it had trained as Approved Claude SMB Trainers would run over 750 workshops in their own communities, and that 14 integration partners were hosting free webinars about their connectors.